# Remote Control in sessions hosted by the Claude desktop app or an IDE

Remote Control is a live connection that Claude Code maintains for a local session, and it depends on a valid claude.ai login. Where that login comes from depends on how the session was started. When the Claude desktop app or an IDE hosts the session, Claude Code takes its login token from that host app rather than from `/login`.

If claude.ai rejects the token, Claude Code asks the host app for a replacement. Two answers end the Remote Control session, and each has its own message, which Claude Code sends to the app.

The first answer is that the app is signed out:

```text
Remote Control stopped — the app running this session is signed out of Claude. Sign in there, then turn Remote Control back on
```

Recovery takes place in the app. Sign in to it again, then turn Remote Control back on there.

The second answer is that the app now uses another Claude account:

```text
Remote Control stopped — the app running this session is now signed in to a different Claude account
```

Claude Code can't carry the ended Remote Control session over to the new account, so a new Remote Control session has to be started under that account.

In both cases, the local session continues to run without Remote Control.

Older releases worded these cases differently. Before Claude Code v2.1.238, a sign-out or an account switch in the host app produced the `run /login` messages that Claude Code uses when it can't refresh a saved login for Remote Control, such as `Remote Control disconnected — JWT refresh failed: no OAuth token — run /login`.